**Claude can run shell commands on our developers' laptops. What can an admin lock down so `curl` doesn't carry session data out, and where would I see it afterwards?**

Claude Code's Bash and PowerShell commands are one of the paths that can carry session content off a machine. The sandbox keys in managed settings, the administrator-level configuration for Claude Code, restrict that path. There are five of them:

- `sandbox.enabled`
- `sandbox.failIfUnavailable`
- `sandbox.allowUnsandboxedCommands`
- `sandbox.network.allowManagedDomainsOnly`
- `sandbox.network.allowedDomains`

For the audit trail, export Claude Code's OpenTelemetry events and query two of them. `tool_decision` shows whether a call was allowed or denied, and `tool_result` records commands that ran. Command strings are added to these events when you set `OTEL_LOG_TOOL_DETAILS=1`. That detail can be as sensitive as the session itself, so enable it only for a collector approved to hold such content.